**Q: How do I keep Claude's tool arguments inside my `input_schema`?**

Set `strict: true` on the tool. That turns on strict tool use in the Claude API, which holds the tool's inputs to its schema:

```json
{
  "name": "book_table",
  "description": "Call this when the user asks to reserve a table",
  "strict": true,
  "input_schema": {
    "type": "object",
    "properties": {
      "party_size": {"type": "integer"},
      "seating": {"type": "string", "enum": ["indoor", "patio"]}
    },
    "required": ["party_size"],
    "additionalProperties": false
  }
}
```

Strict tool use is one of the two structured outputs features, so the schema must follow their rules, including `additionalProperties: false` on every object. On Claude Opus 5.6 and Claude Sonnet 5.6, a single request can include up to 256 strict tools. In a CMEK organization, `strict` isn't available for Claude Fable or Claude Mythos models.